**Q: I'm new on a team whose auth module has hardly any comments. What's a sensible way to get Claude Code to document it without producing junk?**

Take it in four steps: locate the gaps, generate comments, improve them, and verify them.

```text
find functions without proper JSDoc comments in the auth module
```

```text
add JSDoc comments to the undocumented functions in auth.js
```

```text
improve the generated documentation with more context and examples
```

```text
check if the documentation follows our project standards
```

Results get better when you name the style you want, such as JSDoc or docstrings, and explicitly ask for examples. Point Claude Code at the parts that need documentation: public APIs, interfaces and complex logic. The same sequence works for updating documentation that already exists.